# Questions about building an export tool that hands files to Claude

Suppose a product's Claude connector has a tool that exports orders as CSV, and the product's API redirects file requests to storage. The tool returns the file as a download target under the MCP File Uploads and Downloads extension, which is experimental.

**Is an export tool the right place for a download?** Yes. Targets belong in tools meant to hand over a file. The result must not have `isError: true`, and the tool should be safe to repeat.

**What goes in the target?**

```json
{
  "name": "q3-orders.csv",
  "mimeType": "text/csv",
  "size": 20971520,
  "digest": { "algorithm": "sha-256", "value": "..." },
  "url": "https://download.example.com/d/01JD3V9P4Q?sig=...",
  "credentials": "omit"
}
```

**Can the name be `exports/q3-orders`?** No. It needs an extension and can't include folders. The name may also not survive as written, since Claude can shorten or change it.

**Can `url` be the API endpoint that redirects?** No. It must be the address that answers with the file. The server requests the file without following the redirect and uses the storage address in the `Location` header. That address has to be on an approved host. Following the redirect risks using up a URL that works only once.

**Who checks access?** Your server does. It confirms that the user can read the file before it creates the URL.

**May the tool list an export that is still being generated?** No. List it once it is ready to fetch, and leave the file unchanged for as long as its URL is valid.

**How long should the link last?** About an hour. If the storage can do so, the link should serve more than one `GET`.